**Q: Minimum Claude Code version and plugin layout for `claude plugin eval`?**

You need Claude Code v2.1.269 or later to run `claude plugin eval`, the command that scores a plugin against test cases. The first line below prints your installed version, and the second upgrades it:

```bash
claude --version
claude update
```

As for layout, the plugin has to take one of two forms. It can be a plugin directory with a manifest, located at either `plugin.json` or `.claude-plugin/plugin.json`. Alternatively, it can be a skills-directory plugin. Two other conditions apply: git, if installed, must be 2.31 or later, and the runs use the same authentication and model provider as your normal Claude Code sessions.